**Uploaded a PNG to the Claude Files API. What JSON references it in a message?**

Use an `image` content block whose `source` has `"type": "file"` and holds the ID that the upload returned:

```json
{
  "type": "image",
  "source": {
    "type": "file",
    "file_id": "file_011CPMxVD3fHLUhvTqtsQA5w"
  }
}
```

Add this block to the `content` list of the user message in your Messages API request, next to a `text` block with your question. Note the two `type` fields: the outer one names the block (`image`), and the inner one says the source is an uploaded file. JPEG, GIF and WebP uploads take the same shape as PNG. All current Claude models support images.